**Claude API citations: how `content` is assembled**

`content`, in a Messages API response with citations enabled, is an ordered run of `text` blocks. Reading them first to last gives the complete answer. A block that makes a claim supported by a document has a `citations` list attached, while a block that only links claims has no such key.

```json
[
  { "type": "text", "text": "According to the document, " },
  {
    "type": "text",
    "text": "the grass is green",
    "citations": [
      {
        "type": "char_location",
        "cited_text": "The grass is green. ",
        "document_index": 0,
        "document_title": "Example Document",
        "start_char_index": 0,
        "end_char_index": 20
      }
    ]
  },
  { "type": "text", "text": " and " }
]
```

Only the middle block here is cited.